Input that is read back from the cache just once or twice yields a modest saving. That pattern held in Anthropic's October 2026 test of scripted agent tasks on Claude Haiku 5.5, where the median session made 4 requests and the bulk of the input showed up as tool results at request two or three. Pricing those same requests with no caching raised the token cost by a factor of only 1.7. Anthropic attributes this low prompt caching factor on its Claude Managed Agents task set to the short sessions.